Files API uploads on a self-hosted Claude Managed Agents server can be large, and they can take a long time to finish. The Files API is in preview there, and clients send each upload to `POST /v1/files` with the `self-hosted-files-2026-12-09` beta. If a proxy sits between those clients and the server, it must be configured to let such requests through. In practice that means 500 MB bodies, 50-minute requests, no buffering, and an idle timeout longer than 10 minutes.